**Q: `switch-agent-mode` in AI Agents for GoHighLevel is just an on/off toggle, yes?**

Not quite. The `switch-agent-mode` skill in this MakeBox plugin for Claude has three targets: it can switch a GoHighLevel AI agent on, off, or to suggestion mode. It also makes the switch after a check that the agent is ready to talk to customers, so there is a step before the change. The skill is meant for requests phrased with words such as turn on, activate, launch, go live, publish, pause or stop. The plugin's marketplace listing adds that an agent is switched on only after your yes.